**Why a Chrome restart can fix a first connection**

On the very first try at connecting Claude Code to your browser, the Claude in Chrome extension may go undetected, and restarting Chrome is the fix to try. The reason is timing. Turning on Chrome integration for the first time makes Claude Code install a new configuration file, and Chrome loads that file at startup, so a restart lets it read the new configuration. The file in question is Claude Code's native messaging host configuration file.